A developer building an email-template generator with Claude started saving each generated template as a file and attaching it to the eval trace. Afterwards, the button that used to preview the fenced HTML in the response text disappeared from those turns, and she thought she had broken the report.

That behavior is intended. The full report viewer of the Claude API eval hill-climbing workflow follows a rule of one slot per artifact. Ordinarily, fenced `html`, `svg` or `json` blocks in an assistant turn's `content` get a "> Render" toggle. When a turn has `attachments`, the viewer suppresses that inline-render toggle for the fenced blocks in that turn's text.

So the output goes into `attachments` once:

```json
{"role":"assistant","content":"...","attachments":[{"kind":"html","ref":"v2/out/case_3.html"}]}
```

The template renders below the turn from the attached file, and the response text stays plain source that the reviewer can read as markup.